The sensor window is the second-ranked kind of evidence in the breakdown-diagnosis skill of Claude for Manufacturing. It is a configurable period of data from before the failure, pulled from the historian, the system that logs temperature, vibration, pressure and spindle load at high frequency. Claude is told to look for excursions, trends and step changes, not only threshold breaches. The skill's reference illustrates this with a vibration reading that climbed steadily for six hours and never crossed its alarm limit: a bearing failing in plain sight, about which a threshold check reports nothing.